The start time of each completed daily re-read is a value that a Security posture integration with the Compliance API Activity Feed should record. A daily re-read is the once-a-day pass with a 15-day look-back window. The latest recorded start decides the next window after a delay: when more than a day has passed since it, the next daily re-read sets `created_at.gte` to 15 days before that recorded start. The times to record are those of re-reads that complete.